A colleague told Femi, a QA tester, that he'd be offered a copy of his chats while closing his own Claude account. He got to that screen and saw no such button. He refreshed, went back a step, and wondered whether it was hidden somewhere else in the flow.

Femi is using "Start fresh," which members of a Claude Team or Enterprise organization reach from the organization account under Settings > Account > Close your personal account. The next step usually includes "Download your data," a copy of chats, projects, and memory. If that option doesn't appear, a download isn't available for that account.

He should weigh that before continuing. Clicking "Delete account" can't be undone, and the personal account's data will be deleted per Anthropic's data retention practices.